Why would a key that looks healthy be told it is "not restricted to this organization"? A developer at a ski resort group meets that wording while wiring a weekly activity summary to Claude Platform's Compliance API. Her team works in a linked Claude Console organization with Enterprise Frontier Safeguards, and her key dates from before the Compliance API turned on for that organization alone.

The key's age explains the rejection. A key created at that earlier point can cover every organization under the parent, so the Compliance API answers with HTTP 400, type `invalid_request_error`, and this value in `error.details.error_code`:

```text
api_key_not_restricted_to_organization
```

The message adds that the API is on for this organization and off for its parent organization. Changing query parameters will not help. She needs a new Console Admin API key, created in her own organization.